**Getting a tool added mid-session to Claude**

An SDK MCP server, meaning an in-process MCP server in a TypeScript Agent SDK application, may add a tool after the session has started. For Claude to get it, Claude Code has to list the server's tools a second time, which it does on receiving the server's `tools/list_changed` notification. Versions from Claude Code v2.1.286 announce this behavior on the init message (`SDKSystemMessage`) as the capability `sdk_mcp_tools_list_changed`.

```typescript
import { query } from "@anthropic-ai/claude-agent-sdk";

for await (const message of query({ prompt: "Hello" })) {
  if (message.type === "system" && message.subtype === "init") {
    console.log(message.capabilities?.includes("sdk_mcp_tools_list_changed"));
  }
}
```